A cautious in-house attorney at a utility wants to update one monitoring setting but worries that something will be overwritten before he understands the effect, or that he will be asked dozens of setup questions again.

The customize skill of the regulatory-legal plugin, in Anthropic's claude-for-legal repository, sets a fixed order for each edit. It tells Claude to:

1. show the current value,
2. ask for the new value,
3. explain what changes downstream,
4. confirm,
5. write it to the config.

The write comes last, after he has seen the consequences and agreed. One of the skill's guardrails is "One change at a time. Don't re-ask the whole interview." He starts with `/regulatory-legal:customize`, and when the edit is written Claude is to say, "Done. Your next output will reflect the change."